**I read that YMCA South Australia uses Claude. I'd assumed it was mostly a handful of gyms and pools in Adelaide, each with its own back office. Is that about right?**

The network is broader and more centralized than that. Anthropic's Claude case study describes 16 recreation contracts covering aquatic centers, fitness facilities and gymnastics centers, plus around 50 after-school care and early learning sites and some specialist programs. Geographically, these stretch from metro Adelaide to regional centers like Port Lincoln and Whyalla. The back-office work is shared: one small corporate services team handles marketing, technology, finance, risk, and people and culture for the entire 65-site network.